GitHub's OIDC identity token is short-lived: it expires about 5 minutes after issuance. The endpoint that issues it, `ACTIONS_ID_TOKEN_REQUEST_URL`, keeps working until the GitHub Actions job ends. This matters for Workload Identity Federation (WIF) with the Claude API, because the Anthropic SDK rereads `ANTHROPIC_IDENTITY_TOKEN_FILE` whenever it refreshes its access token. A job running longer than the Anthropic token's lifetime should repeat the fetch step at intervals, or wrap it in a background loop, to leave a current JWT in that file.